`CLAUDE_CODE_DIM_BEHIND_DIALOGS` decides how the conversation looks behind a command dialog, such as the one `/model` opens, when Claude Code uses fullscreen rendering. With `0`, the conversation stays at full brightness. With `1`, it is dimmed, except when `CLAUDE_CODE_ACCESSIBILITY` is `1`. The variable requires Claude Code v2.1.346 or later.

```bash
export CLAUDE_CODE_DIM_BEHIND_DIALOGS=0
claude
```